The plugin marketplace in anthropics/knowledge-work-plugins contains 11 plugins that Anthropic open-sourced, describing them as "built and inspired by our own work". They are productivity, sales, customer-support, product-management, marketing, legal, finance, data, enterprise-search, bio-research and cowork-plugin-management. Users can install them directly from Claude Cowork, browse the full collection on GitHub, or build their own.